Two Kubernetes clusters at an elevator-maintenance contractor are meant to use certificates from one shared authority. Both will connect a service-history MCP server to claude.ai, and the Owner asks which secrets to generate.

For a Claude Enterprise MCP tunnel, sharing one certificate authority (CA) among several clusters rules out the setup token option, in which the stack's setup component creates the CA. The engineer must pick one of the two own-certificate options. "Your own server certificate" keeps the CA key out of the deployment, while "Your own CA" places the key in it.

Either choice shortens the Owner's list. The step under **Setup tokens** is skipped whenever the engineer uses their own certificates. The Owner still creates connect tokens, which the tunnel clients connect with, and hands over the tunnel ID and domain.